**Per-message effort on Claude Haiku 5.5 returns a 400. Thinking is `disabled`. Unsupported model?**

The model is supported, but that thinking setting is not. Per-message `effort`, set in a system message's `output_config` under beta `mid-conversation-output-config-2026-07-01`, needs thinking on for two models. Claude Haiku 5.5 returns a 400 with `disabled`, and Claude Sonnet 5.5 returns a 400 with `between_tools`. Turn thinking on to use the feature with either.

The full model list is Claude Fable 5.1 and 5.2, Claude Mythos 5.1 and 5.2, Claude Opus 5, 5.5 and 5.6, Claude Sonnet 5.5 and 5.6, and Claude Haiku 5.5. Some platforms, Amazon Bedrock among them, cover only part of it.